**Clearing out months of finished sessions**

Finished sessions accumulate in a self-hosted Claude Managed Agents database because the server has no age-based removal. A session archived long ago is still there with its full history. Getting rid of it takes an explicit action from you, which the server may turn down if the session is running at that moment, and which leaves the session's ID with the server. That action is deleting the session through the API.